**Q: I figured the token expiry on a Managed Agents vault credential would be epoch seconds or a plain string in Java. Which one is it?**

Neither. For an MCP OAuth credential stored in a vault (the beta Claude Managed Agents container for MCP server credentials), the Anthropic Java SDK's `expiresAt` takes a `java.time.OffsetDateTime`. If you have the expiry as a timestamp string, parse it first. The type is the same whether you are creating the credential or updating it later.

```java
import java.time.OffsetDateTime;

// On BetaManagedAgentsMcpOAuthCreateParams.builder()
.expiresAt(OffsetDateTime.parse("2026-04-15T00:00:00Z"))

// On BetaManagedAgentsMcpOAuthUpdateParams.builder()
.expiresAt(OffsetDateTime.parse("2026-05-15T00:00:00Z"))
```

One helper that returns an `OffsetDateTime` can therefore serve both your create path and your rotation path.